**I keep seeing "EFS" mentioned alongside the Fable models. Who is it actually for?**

EFS stands for Enterprise Frontier Safeguards. Anthropic is introducing it for organizations whose privacy or regulatory obligations make it difficult to have Anthropic hold their retained data.

The need comes from the rules for Covered Models, the Claude models that Anthropic designates for additional safeguards. Claude Fable 5.2, Fable 5.1, and Fable 5 are among them, so by default their prompts and completions are retained for at least 30 days. Every commercial customer can already use those three models on those standard terms without EFS. The offering targets the narrower group for whom retention by Anthropic is the obstacle, and its phased rollout begins in Fall 2026.